**What does a Claude Code self-hosted runner do if the git host says no to its credential? Does the session just start without the repo?**

It depends on the repository's role in the session. When your git host rejects the credential, or you never configured one, the runner retries a few times. If the repository is the one the session pushes its results to, the runner then fails repository preparation.

A repository that the session only reads from is handled differently: in some cases the runner skips it instead of failing. Skipping isn't guaranteed, so give the runner a working, prompt-free credential for each repository a session needs. Self-hosted environments are in public beta on Team and Enterprise plans.